**Q: I do compaction in my own code, so a session spans several contexts. How do I describe one token budget for all of them?**

Use `output_config.task_budget` in the beta Claude Messages API, which configures token budget tracking across contexts. `type` is `"tokens"`, currently the only supported type. `total` is the budget across all contexts in the session, with a minimum of 1024. The optional `remaining` holds the tokens left in the budget; use it to track usage across contexts when implementing compaction client-side. Its minimum is 0, and it defaults to `total` if you don't provide it.

```json
{
  "output_config": {
    "task_budget": {"type": "tokens", "total": 200000, "remaining": 120000}
  }
}
```